Priya trains the finance and sales staff of an insurance broker, and she has to decide whether her next connector workshop should happen in spreadsheets, slides, documents or email. Her guess so far comes from hallway conversations. The Claude API's Get Connector Usage endpoint (`GET /v1/organizations/analytics/connectors`) has the numbers, provided the organization is on a Claude Enterprise plan and the API key has the `read:analytics` scope.

Every connector row includes `office_metrics`, which reports Office Agent activity broken out by Office product under four keys: `excel`, `outlook`, `powerpoint` and `word`. Each key holds `distinct_session_connector_used_count`, the number of distinct Office Agent sessions in which the connector was used. Comparing `office_metrics.excel` with `office_metrics.word` shows where the sessions happen. In date-range mode (`starting_date`/`ending_date`) the count is approximate, with typical error under 2%, and it is null on aggregated rows where a distinct count cannot be computed.